Lucia, a QA tester, has to read connection logs from a Zoom-based desktop client, and she wants words such as "Good" or "Bad" instead of enum values she must look up. The `QualityMonitor` example in the Zoom plugin for Claude's Windows Meeting SDK guide handles this with a private helper, `QualityToString`. A switch statement gives each of the seven `ConnectionQuality` values a readable label, and anything unmatched comes back as "Unknown".

```cpp
const char* QualityToString(ConnectionQuality q) {
    switch (q) {
        case Conn_Quality_Unknown:   return "Unknown";
        case Conn_Quality_Very_Bad:  return "Very Bad";
        case Conn_Quality_Bad:       return "Bad";
        case Conn_Quality_Not_Good:  return "Not Good";
        case Conn_Quality_Normal:    return "Normal";
        case Conn_Quality_Good:      return "Good";
        case Conn_Quality_Excellent: return "Excellent";
        default: return "Unknown";
    }
}
```

The class's `CheckQuality()` method passes its send and receive readings through this helper before printing. Lucia should remember that "Unknown" can mean either `Conn_Quality_Unknown` or the default branch.